Taskaid, a personal workspace for task management and day planning in the Claude marketplace, supports comments on tasks. With Taskaid connected, Claude can do two things with them. It can add a comment to a task, and that comment is dated. It can also correct a comment, where the comment being corrected is one of Claude's own.